**Q: I figured the Equity research plugin in Cowork is the one advisors use for portfolio rebalancing. Correct?**

Rebalancing belongs to a different plugin. The Wealth management plugin helps advisors analyze portfolios, identify drift and tax exposure, and generate rebalancing recommendations at scale. The Equity research plugin handles research workflows such as parsing earnings transcripts, updating financial models with new guidance, and drafting research notes. A third investing plugin, Private equity, supports deal sourcing and diligence by reviewing large document sets, extracting standardized financial data, modeling scenarios, and scoring opportunities against investment criteria. Anthropic added all three to Cowork's library of pre-built plugin templates on February 24, 2026.